# MCP and skills in Claude Code 2.1.353

Claude Code 2.1.353, released on December 18, 2026, changed several things about how Claude Code works with Model Context Protocol (MCP) servers and with skills.

**Skills from servers.** With this release, skills that come from MCP servers became generally available.

**Signing in to a server.** An MCP sign-in can start from a link that Claude gives you. Version 2.1.353 added a confirmation step to that route. Once you finish in your browser, Claude Code asks you to confirm, and the selected answer is No. A session that has no way to ask is sent to `/mcp` instead.

**Hooks that depend on a server.** An `mcp_tool` hook guards an action and relies on an MCP server. The release changed these hooks so that, in some cases, they block the guarded action when the server's connection or session is lost. If the action should go ahead anyway, set this on the hook:

```json
"onFailure": "continue"
```

The choice comes down to which outcome you prefer when the server drops: a stopped action or an action that proceeds without the guard.

**The `/claude-api` skill.** The same release improved this skill. It gained a guide for Managed Agents in C# and guides for batches and files in Ruby and Rust. Its code was also updated to fit the current Anthropic SDKs and to use the helpers built into them.

You can run `claude --version` to see which version you have installed.